**Bringing a different tab to the front**

There are two ways for a tab to become active on request in Claude's browser use tool, the client toolset that your application runs for Messages API requests. If the tab doesn't exist yet, opening it also activates it, which is what `new_tab` does. If it is already open, it must be identified by `tab_id`, and the member for that is `switch_tab`. Seeing what is open is the role of `list_tabs`, and getting rid of a tab falls to `close_tab`.